**Choose the grader before shaping the case data**

A team testing a Claude-powered email drafter might start by writing one correct answer per input and then search for a grader that can use those answers. That order is backwards. Drafted emails have no single correct answer, and a grader suited to them may need something other than ground truth. The team should settle how outputs will be graded and then store whatever that method needs beside each input. In most eval cases, the field that carries this material is called `expected`.